Project instructions are standing rules for Claude that take effect only inside one Claude Project. In Claude Cowork they are added on top of the user's Instructions for Claude, the rules that cover every task, so work inside the Project is subject to both sets. A user edits Project instructions on the Project's own page, under Instructions. Tasks run outside that Project are not affected by them.